A team holding an eval for its Claude API calls and a list of cost levers, such as caching, batching, effort and model choice, does not apply them all at once. It alters one lever, scores the result against the eval, and decides between two outcomes: keep or revert. Then it moves to the next lever and repeats. Working through the levers in this way is called a hillclimb, and having an eval is its precondition.